**Decision guide: will a given tool work with Anthropic's sales plugin?**

The sales plugin in Anthropic's knowledge-work-plugins repository describes its workflows by category of tool rather than by product. To place a tool, identify its category and then see which case below applies.

**The tool is an included server.** The plugin's `.mcp.json` file pre-configures specific MCP servers, the connections to particular products. For docs and knowledge base (`~~knowledge base`), these are Google Drive, Notion, Atlassian (Confluence) and Microsoft 365 (SharePoint). For competitive intelligence (`~~competitive intelligence`) the included server is Similarweb, and for project tracking (`~~project tracker`) it is Atlassian (Jira).

**The tool is included but takes an extra step.** Google Drive, Gmail and Google Calendar have entries in `.mcp.json` with no URL, so you connect them through Claude's connector settings. SharePoint comes through Microsoft 365, which needs setup at the organization level.

**The tool is not included, but it has an MCP server in the right category.** It works, because the plugin is tool-agnostic and accepts any MCP server in that category. The plugin names some candidates as other options: Box, Dropbox and Guru for documents, Crayon and Klue for competitive intelligence, and Linear and Asana for project tracking.

**Nothing is connected.** The skills remain usable. Every one of them can work from an export that you upload or notes that you paste, with no connector in place.